Zoom's Device Authorization Flow, the OAuth flow for browserless devices such as TVs and kiosks, requires two credentials: a Client ID and a Client Secret. Per the Zoom plugin's OAuth flows guide, its access token lasts 1 hour. The refresh token has a lifetime that varies; roughly 90 days is common for some user-based flows, and the guide says to treat this as changeable behavior.